Changing TSP accounts in Zoom maps to three classic OAuth scopes, per the list in the Zoom plugin of Anthropic's knowledge-work-plugins repository. Adding, updating or deleting a user's TSP account and setting a TSP user's global dial-in URL fall under `tsp:write`. A fifth operation, "Update an account's TSP information", is added by `tsp:write:admin`. For viewing and managing a sub account's TSP account info, the scope that spans all eight TSP APIs, the three reads and five writes, is `tsp:master`.